An empty list of saved portfolios and saved households on a portfolio analytics platform says only that nobody has saved anything for that client yet. It is no sign that the household is unknown, since custodian-synced accounts are never included in either list. Claude checks both lists first, and reports them as separate kinds of subject, because the analytics work from a saved portfolio and the advisor may already have one, either their own or one from an earlier prep. The check is required by `/pre-meeting`, the meeting-prep skill in Anthropic's Claude for Financial Advisors plugin.